Telling Claude in plain words to do something "every day at 6am" is sufficient to put that work on a recurring schedule. Asking in natural language like this is the most common route, though not the only one: a person can instead go to Scheduled in the sidebar, supply the prompt there and choose when it runs. Either path produces a scheduled task, meaning a saved prompt that Claude runs automatically.